Protecting a server-side route or endpoint with rate limiting, bot detection, email validation and abuse prevention is the stated purpose of one deprecated skill in the Arcjet plugin for Claude. Its replacement, according to the marketplace listing, is the `arcjet` skill, which lists HTTP routes among the things it protects. The deprecated skill's name is `add-request-protection`.